Users of a band name generator drag a "wildness" slider from 0 to 2, and the app forwards the number with each OpenAI SDK call. After pointing the client at the Claude API, the developer wonders what each slider position will do.

The field involved is `temperature`. The OpenAI SDK compatibility layer accepts values from 0 to 1 inclusive and caps anything higher at 1, so 1.6 is treated as 1. The lower half depends on the model. Claude 4.7 and later models, such as `claude-opus-4-7`, and Claude Mythos Preview return a 400 error for any value under 1, so requests to them should omit `temperature` entirely. For those models the developer disconnects the slider from the request. A request that carries both `temperature` and `top_p` also returns a 400 error.